# Questions and answers: invalid MCP tool schemas and Claude Code's logs

**Which MCP (Model Context Protocol) tool schemas does Claude Code test against the JSON Schema draft 2020-12 meta-schema?**
Those with no `$schema` and those declaring draft 2020-12. Any other declared dialect skips the test, though Claude Code still checks the schema's top-level property names.

**How do I learn why a tool was excluded?**
Look in the server's log, or ask Claude, which Claude Code informs of each excluded tool and the reason. Once the schema is fixed on the server, the tool reappears the next time the server's tools are loaded.

**What does `input schema would be rejected by the Anthropic API` mean?**
The server's log records it when feature flag fetching is on but the flags haven't arrived. In that state Claude Code doesn't exclude a rule-breaking tool, and Claude gets it unchanged. Before v2.1.328, tools also weren't excluded with fetching off.

**How does `the API refused this tool's input schema` differ?**
This debug log line reports an actual rejection in a request and names the tool. Claude Code strips some or all of the schema and sends the request again, which leaves the tool callable. Before v2.1.300, every turn containing the refused schema failed with a 400 error that named the tool by its position.

**I maintain the server. What should I do about a refusal?**
Read the end of that line, where `The API said:` is followed by the API's reason, and fix the schema on the server. Validate the arguments you receive as well, because Claude's calls might not match your schema.